**`provider_config` for an AWS key in the Update External Key response**

`provider_config`, as it appears in the example response of the Claude API's Update External Key endpoint, describes an AWS key with four fields. `type` is `"aws"`. `kms_arn` is the ARN (Amazon Resource Name) of the KMS key. `region` holds a value such as `us-east-1`, and `role_arn` holds a role ARN such as `arn:aws:iam::111122223333:role/anthropic-cmek`.

```json
"provider_config": {
  "kms_arn": "arn:aws:kms:us-east-1:111122223333:key/abcd1234-5678-90ab-cdef-000011112222",
  "type": "aws",
  "region": "us-east-1",
  "role_arn": "arn:aws:iam::111122223333:role/anthropic-cmek"
}
```